Outbound network traffic from workflow jobs that call Claude is filtered in the anthropics/claude-agent-sdk-typescript repository, and the filtering comes from the runner those jobs use. For that reason the repository's CLAUDE.md forbids switching such a job to a different runner. The runner is hosted by GitHub and is named in the job's `runs-on` setting:

```yaml
runs-on: ubuntu-24.04-firewall
```